Chess students upload their games to a coaching site, where a single agent annotates the moves and occasionally gets a second opinion from a more capable model. It has never had helpers, and the developer wants it to stay that way through the move off `coordinator`. His first thought is to switch off only the agent's ability to define its own helpers.

Claude Managed Agents (beta) rejects that request. Disabling `subagents.inline_agents` while listing no agents fails with a 400 error. For an agent with an advisor model and no subagents, the whole `subagents` setting should be disabled:

```json
{
  "multiagent": {
    "type": "multiagent_20261001",
    "subagents": { "type": "disabled" },
    "workflows": { "type": "disabled" },
    "advisor": { "type": "enabled", "model": "claude-opus-5-6" }
  }
}
```

The `workflows` line also blocks background workflow runs, which would otherwise be enabled by default. Neither `multiagent_20261001` nor advisors are available on Amazon Bedrock.